**Q: What is `self_hosted` in Claude Managed Agents? Agent setting or something else?**

It's a kind of environment, not an agent setting. In Claude Managed Agents (beta), an environment determines where the agent's tools and code run, and a `self_hosted` environment is the one you create when that place should be a sandbox on your own infrastructure. After creating it, you put its ID in the new sessions and deployments that should run there. The agent stays as it is, because the model, prompt and tools are defined on the agent rather than on the environment. The environment alone doesn't execute anything: you also run a worker, the program that carries out the agent's bash and file tool calls on your machines.